Stuck in an identity provider's admin console, Greta wants someone to tell her which menus to click so that her Model Context Protocol (MCP) server works. Meanwhile an engineer at that vendor, Sam, knows the product cannot implement one part of the flow and wonders whether saying so is welcome.

The MCP Authorization Interest Group treats the two differently. End-user product configuration walk-throughs are out of scope: the group discusses patterns, not step-by-step setup for individual identity provider (IdP) products. Vendor-reported constraints on what an authorization server or IdP can or cannot implement are in scope as deployment experience. Sam can post the limitation in a thread in `#auth-ig` on the MCP Contributors Discord. Greta needs her click-by-click help from elsewhere, though she can raise the underlying integration pattern with the group.